**Three prompting techniques for Claude image tasks**

Three prompting techniques can dramatically improve Claude's accuracy on images sent through the Claude API:

- Provide detailed guidelines and analysis steps.
- Use one-shot or multi-shot examples, meaning one or several worked examples placed in the message.
- Break a complex task down into smaller steps.

They are the same kinds of techniques that work for text prompts.